Before handing a documentation agent over to another team, Hannah wants to record whether its write tool is switched on and what permission rule applies when it runs.

Both answers are in the `anthropic_beta_agent` data source, the part of the Anthropic Terraform provider that retrieves a Claude Managed Agents agent. The provider is in public beta. The nested block `tools.agent_toolset_20260401.configs.write` contains two attributes:

```text
tools.agent_toolset_20260401.configs.write
  enabled            (Boolean)
  permission_policy  (Attributes)
```

`enabled` is the Boolean that answers her first question. `permission_policy`, the permission policy for tool execution, answers the second through its nested options `always_allow`, `always_ask` and `auto`. Both attributes are read-only. To record a particular revision, Hannah sets the data source's optional `version`, which must be at least 1; omitting it returns the most recent version.